With the last wave of staff migrated, the CIO of a regional bank wants the old Claude setup gone this week, including its domain and single sign-on (SSO) configuration. The bank now runs Claude Desktop on 3P, where the desktop app sends inference through its cloud provider, and she has asked an Owner to find the delete option for the Claude Enterprise organization.

Before closing anything, the bank's admins should confirm with their Anthropic account team which domain and SSO settings the new deployment still relies on. After that confirmation, they talk to the same team about ending the plan. Deleting the organization is a separate step that the Owner she asked can't complete: the Primary Owner must send the request to Anthropic Support.